Back from two weeks of leave, account director Henrik faces a full inbox, several missed meetings and long chat histories. He needs to know what the client said and what his team decided.

Claude's Microsoft 365 connector, used with his work or school account, reaches all three places. In Outlook email, Claude searches threads and accesses message content and metadata, filtering by date, sender, subject and other criteria, so Henrik can ask for the client's messages from his leave dates. In Outlook Calendar, Claude reviews meeting summaries, attendee information and content, which helps him catch up on missed meetings or prepare for upcoming ones. In Teams, Claude accesses chat messages and channel discussions and can find decisions made across conversations, but only those where Henrik is a participant.